**Briefing: the React Aria plugin in the Claude marketplace**

React Aria is a plugin listed in the Claude marketplace on claude.com, at https://claude.com/marketplace/plugins/react-aria. The listing states its purpose in one line: "Build accessible UI components with React Aria." UI stands for user interface, so the plugin is aimed at work on accessible interface components made with React Aria.

*What it provides.* The plugin's stated function is documentation browsing. In the listing's words, it "Provides tools for browsing the React Aria documentation." The purpose and the function are therefore two separate things: building accessible components is the goal, and access to the documentation is what the plugin supplies toward that goal.

*Where the content comes from.* The material that the plugin works with is the React Aria documentation content available at https://react-aria.adobe.com. That address is the one content location the listing names.

*The tools.* Three tools appear on the listing, in this order:

1. `list_react_aria_pages`
2. `get_react_aria_page_info`
3. `get_react_aria_page`

All three names contain `react_aria_page`. One begins with `list` and uses the plural `pages`, while the other two begin with `get` and use the singular `page`. The two `get` tools differ in name only by the suffix `_info`.

*How it is added.* The listing carries an "Add to Claude" link, which opens in a new tab.